**If a test keeps failing on a long run, isn't it fine for Claude to tweak or delete it and move on?**

No, and your prompt should say so. A removed or edited test can leave functionality missing or buggy. On a task spanning several context windows, have Claude write tests before it starts work and track them in a structured file such as `tests.json`, which improves its ability to iterate over the long term. Then add this reminder:

```text
It is unacceptable to remove or edit tests because this could lead to missing or buggy functionality.
```

The progress notes in `progress.txt` can echo the warning about removal:

```text
- Note: Do not remove tests as this could lead to missing functionality
```